An organization may lack a security control, which is a recommended setting or practice, and decide to accept the resulting risk. A person can record that position in an attestation, a statement about the control, with the value Accepted risk. In the Security posture activities that the Compliance API Activity Feed returns, this value is written `accepted_risk` and is found in the `status` field.